**Incident review: fallback requests went out without their annotation**

*Background.* A Go service calls Claude through the Anthropic SDK with two middleware, meaning code that runs before a request is sent and after its response returns. One is the team's own annotator, which tags outgoing requests. The other is the SDK's built-in refusal-fallback middleware, which automatically resends a request to a fallback model after Claude declines it with `stop_reason: "refusal"`.

*What was observed.* Declined requests were being resent as intended, yet the resent requests carried on without the annotator running for them.

*What was ruled out.* Refusal fallback does nothing until it is registered, and the service had registered it. It handles declined requests sent through the beta Messages client, and the service was calling `client.Beta.Messages`, the Go and C# spelling. Python uses `client.beta.messages`, Java `client.beta().messages()` and PHP `$client->beta->messages`.

*Cause.* The annotator was the first argument to `option.WithMiddleware(first, second)` and refusal fallback was the second. Middleware executes in registration order, each one wrapping the next, so the annotator sat outside: first on the way out, last on the way back. The request to the fallback model travels only through middleware registered after refusal fallback, and the annotator was registered before it.

*Fix.* The team swapped the two arguments. With refusal fallback first, the annotator runs for the original request and again for the resent one.

*Follow-up.* The service also streams some responses. For a streaming request, the middleware can pass a refusal back to the calling code without resending, even with a fallback model still unused. The streaming path now handles `stop_reason: "refusal"` itself.